Archiving a memory store for the first time also moves its last-changed time, but only that first archive does so. The public beta Anthropic Terraform provider reports these times on each item of the `anthropic_beta_bedrock_memory_stores` data source: the last change is `updated_at`, the moment of creation is `created_at`, and the moment of archiving is `archived_at`, which is null for a store that hasn't been archived.

```hcl
data "anthropic_beta_bedrock_memory_stores" "listing" {
  include_archived = true
}

output "archived_ids" {
  value = [
    for s in data.anthropic_beta_bedrock_memory_stores.listing.items : s.id
    if s.archived_at != null
  ]
}
```